Write tools in Claude's Microsoft 365 connector let Claude change content, such as by sending email or editing files. When they are on, test one before announcing the connector: ask Claude, "Draft an email to myself, but don't send it," and then look for the draft in Outlook. A companion test asks Claude to find a known SharePoint document. If either request fails on a Team or Enterprise plan, check which Microsoft permissions the tenant has approved.